# Exercise: choose a workspace and a scope for a new CMEK key

An organization on Claude Platform on AWS is creating its first customer-managed encryption key (CMEK), an AWS KMS key in its own AWS account. It has four workspaces:

- the Default Workspace
- `research`, in use for months, no key attached
- `billing-bot`, created today, no key attached
- `archive`, in use for months, no key attached

**1. Which workspaces are eligible, and which is best?**

The Default Workspace is excluded outright. The other three qualify because none has a key yet. `billing-bot` is the ideal target: attaching a key leaves existing data under Anthropic's key, which is what would happen to the contents of `research` or `archive`.

**2. The team wants only `billing-bot` to encrypt and decrypt with the key. Which scope is that?**

The key policy's conditions offer three scopes: all workspaces in the AWS account, listed workspaces for encryption and decryption, and listed workspaces for every call, `kms:DescribeKey` among them. The team wants the second, which is how Anthropic's sample policy is written. It needs the compartment ID of `billing-bot`.

**3. Where does that ID come from?**

Call the Get Workspace endpoint and read `compartment_id`. Alternatively, open the Claude Console's Data retention page (platform.claude.com/data-controls/retention), select `billing-bot` from the top dropdown, and find **Compartment ID** under **Encryption key**.

**4. Later the team adds `research` to the same key. Can the list hold only `research`?**

No. Any list in the policy must include all workspaces the key is already attached to, so `billing-bot` stays on it. The earlier data in `research` remains under Anthropic's key.